During an online choir rehearsal, one singer's barking dog drowns out the conductor. The volunteer who built the choir's website wants buttons to silence one person, silence everybody, cut incoming sound and flip the camera image. The site runs the Zoom Meeting SDK Web Client View, where the global `ZoomMtg` object holds the controls.

The Client View skill in the Zoom plugin for Claude gives one method per need:

```javascript
// Mute/unmute specific user
ZoomMtg.mute({ userId, mute: true });

// Mute/unmute all
ZoomMtg.muteAll({ muteAll: true });

// Stop incoming audio
ZoomMtg.stopIncomingAudio({ stop: true });

// Mirror video
ZoomMtg.mirrorVideo({ mirror: true });
```

`mute` targets a single `userId`, while `muteAll` applies to everyone. Each method has its own flag name: `mute`, `muteAll`, `stop` or `mirror`. Two of them are rate limited, with `mute()` at 1 second and `muteAll()` at 5 seconds.